A catering-orders startup runs Docker Compose on developer laptops and Helm in its cluster. A new hire must set up the component that forwards Claude Platform traffic to the team's MCP server in both places, and she asks where the settings go and which ones she cannot skip.

That component is the MCP tunnel proxy, part of MCP tunnels on Claude Platform (research preview). Under Compose it reads `/etc/mcp-gateway/config.yaml`. Under Helm it reads a rendered ConfigMap, which is populated from the `gateway.config.*` values.

Four fields have no default in either setup:

- `listen_addr`: the address and port to listen on.
- `tls.cert_file`: the path to the server TLS certificate.
- `tls.key_file`: the path to the server TLS private key.
- `routes`: the map from subdomain or full hostname to upstream URL.

`tunnel_domain` also becomes required if her `routes` keys are bare subdomains such as `wiki`.